Ravi added a new inspector to the agency's staff directory last week, yet he can't find her anywhere among his organization's members in Claude for Government. He expected at least to see her name listed without access, and he has started to suspect a typo in her directory entry.

A full seat tier can produce exactly this symptom. In Claude for Government, a joining person whose group-mapped tier, or whose **New members start here** tier, is full gets no seat. When a full tier is the reason, someone new from the organization's directory isn't added to the organization yet. That differs from other people without a seat, who are **Unassigned** and have no model access. Before hunting for typos, Ravi can open the **Seats** page as an organization owner and see whether the inspector's tier shows **Assigned** equal to **Limit**.